# FAQ: access and data handling for Claude's tool search tool

Tool search lets Claude locate tools in a large catalog and load their definitions on demand. These questions cover where it can be called and what happens to the data.

**Do I need a particular model?**
No. Every model supports tool search through the Messages API, at the `/v1/messages` endpoint.

**Can a Managed Agents agent use it?**
No, the tool is unavailable in Managed Agents.

**Which platforms carry it?**
Messages API support covers the Claude API, Microsoft Foundry, Claude Platform on AWS, Amazon Bedrock, and Claude Models on Google Cloud, whether Anthropic managed or Google managed.

**My code calls Bedrock's Converse API. Will it work?**
It will not. On Amazon Bedrock's `bedrock-runtime`, tool search is offered through InvokeModel and not through Converse.

**Are streamed and batched requests supported?**
Both are. Tool search events arrive as part of the stream when streaming is on, and Message Batches API requests may include the tool.

**Where does the search execute, and what is kept?**
Anthropic runs it as a server-side tool. For each call, the tool definitions in the request are searched in memory, and nothing is stored once the response is done.

**What is its zero data retention status?**
Tool search is eligible for zero data retention, though restrictions apply to Covered Models.

**Does that eligibility extend to HIPAA?**
No. The two statuses are separate, and tool search is not eligible for HIPAA.